Pages, views and charts are covered by four tool names in a customer relationship management (CRM) Connector for Claude. Two deal with pages, `create_page` and `update_page`; `create_view` is the one for views; and `create_chart` is the one for charts. The Connector that lists them in the Claude marketplace on claude.com is the one for Day AI, an AI-Native CRM whose customer data Claude can access directly through it.